**Q: I've supervised clinics for years and expect that telling clients about AI use is something we have to decide and write down ourselves. Is that how Claude for Law School Clinics treats it?**

It is. The README of Anthropic's plugin tells clinics to decide whether and how they disclose AI use to clients, and to document the decision. Before using the plugin on real client matters, a clinic should confirm its client consent and disclosure practices for AI-assisted work with the supervising attorney and the school's IT / ethics office. The authorities the README points to are ABA Formal Opinion 512 (2024), the state bar's AI guidance if there is any, and Model Rules 1.1, 1.4, 1.6 and 5.3.